**Sorting Android and iOS settings at startup**

A code reviewer named Hana opens a pull request for a React Native app that embeds Zoom meetings. The author put every startup setting into one object, and she wants to tell him which ones belong to which phone platform.

According to the Wrapper API Reference in the Zoom plugin, a partner-built Claude plugin in Anthropic's knowledge-work-plugins repository, four fields in the init config of the Zoom Meeting SDK React Native wrapper are labeled by platform. The init config is the object given to `initSDK(config)`.

```ts
logSize?: number                      // Android
bundleResPath?: string                // iOS
appGroupId?: string                   // iOS
replaykitBundleIdentifier?: string    // iOS
```

One field, the number `logSize`, is for Android. The three strings, `bundleResPath`, `appGroupId` and `replaykitBundleIdentifier`, are for iOS. All four are optional, so Hana's comment suggests setting `logSize` in the Android configuration and the other three in the iOS one.